Mei runs the inference gateway for a logistics company. She wants to serve plugin files from it to staff who are already signed in to Claude Desktop on 3P, without issuing a second token.

A `url` plugin marketplace, a `marketplace.json` catalog served over HTTPS, does this when its `credentialKind` is `"inferenceCredential"`. The marketplace becomes private to signed-in members with no separate credential. Claude Desktop sends a credential only when the marketplace sits on one of two origins. The gateway receives the same `Authorization` bearer used for inference; an API key sent as `x-api-key` doesn't work. A bootstrap server receives the bootstrap sign-in token, or the `bootstrapHeaders` and `bootstrapHeadersHelper` headers.

If a device has no credential to send, Claude Desktop makes no request at all. When Mei sees no traffic from a device, its diagnostic report says why.